An engineer at a software consultancy is tidying a server that connects an AI agent to the team's Jira tickets. The previous owner gave it a name containing a year, a version number and one feature, and he wants something conventional.

Since it is an MCP (Model Context Protocol) server on v1 of `@modelcontextprotocol/sdk`, he follows the Node/TypeScript guide in the mcp-builder skill from Anthropic's anthropics/skills repository, which is for projects already on v1. Its quality checklist requires the server name to follow the format `{service}-mcp-server`. The guide specifies lowercase with hyphens and gives `github-mcp-server`, `jira-mcp-server` and `stripe-mcp-server` as examples. A name should be general rather than tied to specific features, descriptive of the service or API, easy to infer from the task description, and free of version numbers or dates.

```typescript
const server = new McpServer({
  name: "jira-mcp-server",
  version: "1.0.0"
});
```